**Migration memo: replacing a hand-written keep-tail summarizer**

*Current behavior.* The harness writes its own summary of old turns, splices it into the front of `messages`, and keeps the recent tail. On a model with preserved thinking, a replayed `thinking` block is checked against the conversation before it, so rewriting the front of the history is an edit.

*Replacement.* On-demand compaction, beta `compact-2026-09-04`, provides an append-only form of keep-tail and background compaction. It is offered on the Claude API, Claude Platform on AWS, Google Cloud Vertex AI, Microsoft Foundry and Claude in Amazon Bedrock (`bedrock-mantle`). Model coverage differs by platform: treat it as unavailable for Claude Fable 5.2, Claude Mythos 5.2 and Claude Mythos 5.1 on Amazon Bedrock.

*Building the body (Python).* Start from `sent`, the saved body of a request that already went out with these fields:

```python
body = {key: sent[key] for key in ("model", "system", "tools", "thinking", "messages")}
body["max_tokens"] = 16000
body["compaction"] = {"type": "summarize"}
```

The messages are unchanged, and the model and the `system`, `tools` and `thinking` settings are the conversation's own. Send the beta header with this body and with every request that later carries the returned `compaction` block.

*Changes to existing logic.*

- Remove the lock that blocks user input during summarization. Turns can proceed against the full history while the compaction request runs, as long as nothing already sent is edited.
- Add a check on the message that follows `sent["messages"]`, since it becomes the first kept message. It cannot share the role of the last summarized message, and it cannot be a `role: "system"` message, because the API would merge it in either case.